**Q: Which Claude models still take `budget_tokens`? Auditing our configs.**

The fixed thinking budget, `thinking: {type: "enabled", budget_tokens: N}`, has been removed from Claude Opus 5.6, Claude Sonnet 5.6, Claude Opus 5.5, Claude Opus 5, Fable 5/5.1/5.2, Opus 4.8 and Opus 4.7. Any config that sends it to one of those gets a 400 from the Claude API. Replace it there with:

```json
{"thinking": {"type": "adaptive"}}
```

The two Haiku versions differ from each other. Claude Haiku 5.5 also returns a 400 for the budget form, whereas Claude Haiku 4.5 accepts `budget_tokens` on every API version. On a model that accepts a budget, keep it below `max_tokens`, because `budget_tokens` greater than or equal to `max_tokens` is a 400 of its own.